# How to move an existing Claude Team plan to the pricing for scientists

The Claude Team plan for scientists is a discounted Team subscription for verified academic and non-profit research groups. Standard seats cost $0 and Premium seats cost $15 per user per month. The discount lasts 12 months, is offered to a limited number of groups, and covers 1 to 25 seats per group. A lab that already pays for a standard Team plan can have this pricing applied to that plan.

**Before you begin.** The existing Team plan has to be one that you manage. Applications are open to principal investigators (PIs) or equivalent at accredited universities and nonprofit research institutes, in the natural sciences, mathematics, computer science, engineering and related fields. For-profit companies, contract research organizations and industry R&D teams should look at the standard Team and Enterprise plans instead.

1. **Get verified.** Complete the application flow at claude.ai/labs-verification/attestation. This step establishes that you are eligible for the discounted plan, and it must come first: the discount can be applied only after verification.
2. **Check how the plan is billed.** Find out whether your Team plan is on annual billing. If it is, and you apply the discount partway through the annual term, the plan changes to monthly billing at the discounted rate. The unused part of what you prepaid is kept as a credit on the workspace's billing account.
3. **Apply the discount.** Once verified, open **Settings > Account**, find **Program verifications**, and apply the discounted pricing to the Team plan that you manage.

These steps are for a standard Team plan receiving the discount for the first time. Workspaces that were already on the discounted Team plan before August 27, 2026 move to the new pricing automatically for charges after that date and need to do nothing.